**"Goldfish to colleague" in 45 minutes**

Taking a Managed Agent that forgets between sessions from "goldfish to colleague" in 45 minutes is the aim of one Code with Claude workshop run by Anthropic. Two memory primitives are added in order: a memory store, which gives persistence across sessions, and then the Dreaming Service, which consolidates past transcripts. The workshop's title is "Agents That Remember", and its directory in `anthropics/cwc-workshops` is `agents-that-remember/`.